Two user interface modes matter when checking delegate callbacks in a macOS Zoom Meeting SDK app: the default UI and a custom UI. Validation should be done under both, so a check made in only one mode leaves the job incomplete. This advice is one of the guardrails that accompany the attendee join and host start flows in the macOS Join/Start Pattern, part of the Zoom plugin for Claude in anthropics/knowledge-work-plugins.